Issue management in the Canopy build plan, from Anthropic's archived repository anthropics/riv2025-long-horizon-coding-agent-demo, covers the life of an issue in the JIRA-like Canopy app. Issues can be created, edited, deleted with confirmation (with an option to archive instead), cloned as a duplicate with a new key, and moved to another project, which updates the key prefix. Parent-child links join epics to stories and stories to subtasks. Issues can be watched and shared. Bulk operations on multi-selected issues change assignee or priority, add or remove labels, move to a sprint, or delete.